A candle maker sells only through her online store, has no accounting software connected, and wants to know what cash to expect this quarter. Her Shopify connection alone is enough for the cash-flow-snapshot skill in Anthropic's Small Business plugin, since for a commerce business Shopify is often the largest inflow. The skill uses orders, read with `list-orders`, as the inflow and adds payout timing.

One step may not work. The payout read can fail because the connector's scopes exclude Shopify Payments. In that case the skill tells Claude to ask the owner for her payout schedule and build the model from her answer. Claude is never to infer a lag between orders and payouts, so if the read fails she should expect a question about when her payouts arrive.